**Holding a glossary ready without generating text**

A translation-review tool sends a large glossary and the document so far with each request. While the reviewer reads, the tool asks Claude to "reply OK", then throws the answer away. The developer wants the same effect with nothing to discard, across several models.

A pre-warming request to the Claude Messages API does this. Re-send the previous request with `max_tokens: 0`, without `stream`, and with the same prefix and headers. It refreshes the prompt cache's lifetime, returns no output, and costs little more than the cache read, whose price differs by model.

In Anthropic's tests, such a request refreshed an existing cache entry on Claude Fable 5.1, Claude Opus 5.5, Claude Sonnet 5.5 and Claude Haiku 5.5. It is rejected with `thinking.type: "enabled"`, structured outputs, a forced tool choice or the top-level `compaction` parameter.